# Worked example: wrapping an issue tracker's cloud API

Suppose a developer writes: "I want to wrap an API for Claude. It's a cloud REST API for issues." The phrase "wrap an API for Claude" is one of the triggers for the `build-mcp-server` skill in Anthropic's mcp-server-dev plugin, alongside "build an MCP server", "create an MCP", "make an MCP integration", "expose tools to Claude", "make an MCP app" and general talk of building with the Model Context Protocol (MCP).

**Discovery.** The skill puts discovery before code, since a wrong early shape causes painful rewrites. This message leaves questions open, so Claude is to ask them conversationally in one batch and hold off scaffolding. A message that answered everything would lead straight to a recommendation.

**Deployment.** A cloud API (SaaS, REST, GraphQL) points to remote HTTP, and pure logic defaults there too. A local process, filesystem or desktop app would have suggested local stdio or MCPB, a local server bundled with its runtime. Hardware, OS-level APIs or user-specific state would have suggested MCPB. Told to be opinionated and name one path, Claude has the default to recommend: a hosted remote streamable-HTTP server, chosen unless the local machine must be touched.

**Tools.** The developer lists four actions:

```
create_issue
update_issue
search_issues
add_comment
```

Four is under about 15, so each action gets one tool. Dozens to hundreds would call for search + execute.

**Hosting.** Cloudflare Workers is the skill's fastest option, reaching a live URL in two commands (`references/deploy-cloudflare-workers.md`). An Express or FastMCP scaffold runs on any host (`references/remote-http-scaffold.md`).